**Is there a separate result class for zoomed-in captures, or am I just not finding it?**

There's no separate one to look for. In a driver for Claude's browser use tool, built on the browser toolset class that is in beta in the Python and TypeScript SDKs, the `zoom` member returns the same type as the `screenshot` member: `BetaScreenshotResult`. Claude reads either result as one image block. Like every successful result from the toolset, it ends with a `browser_state` block, which the SDK builds from the state report that your driver supplies through `_browser_state` (TypeScript: `browserState`).